Work on a redesigned seat map for a ferry-booking site lives on a branch named `seat-map`, yet the review agent keeps commenting on the older code. Nobody told the session which version to fetch.

In Claude Managed Agents (beta header `managed-agents-2026-04-01`), a `github_repository` resource checks out the repository's default branch unless the optional `checkout` field says otherwise. The field takes either a branch or a commit. For the redesign, the Python entry in the session's `resources` list is:

```python
{
    "type": "github_repository",
    "url": "https://github.com/org/repo",
    "authorization_token": "ghp_your_github_token",
    "checkout": {"type": "branch", "name": "seat-map"},
}
```

If the team later wants a review of one exact revision, they swap in `{"type": "commit", "sha": "..."}` with the commit's SHA. A branch is identified by `name` and a commit by `sha`. C# and Go capitalize the field as `Checkout`.